**`inference_geo` requires model support**

The `inference_geo` field in the `model` object of Claude Managed Agents pins model requests to `"us"` or `"global"`, but only for models that support geographic inference pinning. Setting it on a model without that support returns a 400 error. The relevant model is the one named by `id` in the same object as the pin.